# Worked Example: Tracing One Query Through the Claude Agent SDK Research Agent

This trace follows a hypothetical request through the research agent in the `claude_agent_sdk` folder of the anthropics/claude-cookbooks GitHub repository. The message names in quotation marks are the labels used in `research_agent/architecture_diagram.md`, the file that diagrams the agent.

**The parts involved.** The user deals with a single Research Agent, which is the component that calls the tools. Two tools are drawn beneath it: WebSearch, and Read for files and images.

**The request.** Suppose a user has a chart saved as an image and asks how it compares with information on the web. One possible run goes like this:

1. The user sends the question to the agent as the "Query" message.
2. The loop marked "Until Complete" begins. In the "Think" step, the agent decides to look at the chart first.
3. A "Search/Read" request goes to the tools. Read is the fitting tool, since it covers images as well as files. The tools reply with "Results".
4. Because the comparison is unfinished, the loop runs again. The agent thinks, sends another "Search/Read" request, this time for WebSearch, and receives a new set of "Results".
5. With the task complete, the loop ends and the agent sends the "Answer" message to the user.

**What stays the same across runs.** A different question could take more or fewer passes, or use the tools in another order. The documented flow keeps the same shape: a query comes first, the cycle of thinking, calling tools and receiving results repeats until completion, and the answer comes last.